**I'm using one of Anthropic's own client tools next to my custom ones. Safe to add `input_examples` across the board?**

Not across the board. In the Claude API, `input_examples` (the optional array of sample inputs on a tool definition) works on user-defined tools, the ones where you write the `name`, `description` and `input_schema`. Among Anthropic-schema client tools, which are declared by a date-versioned `type`, only some accept the field.

Your custom tools can take it, then, while each Anthropic-schema tool needs a check first. The tool reference has a Tool definition properties table, and its `input_examples` row shows which kinds of tools accept examples. On your own tools, make sure that every example is valid against the tool's `input_schema`.